`No file is found with the provided id.` is the 404 body that the Claude Compliance API returns for a `claude_proj_file_...` ID. It often does not mean that the file is gone. Every save assigns the file a new ID, and an ID from before the last save usually triggers this error although the file remains. To get the current ID, list the project's attachments:

```text
GET /v1/compliance/apps/projects/{project_id}/attachments
```